Client-side fallback suits developers who use the Claude SDK and want refusal retries configured once, as a setting on the client. A refusal is a response that a safety classifier declined, and fallback sends that request to another model. The feature is in beta. Its cost in traffic is that every retry goes out as another request, unlike server-side fallback, also in beta, where the API retries inside one request.